In a travel-planning app, one helper agent looks up flights and another looks up hotels. The app paints a green check whenever a helper goes quiet, and users have begun seeing checks next to searches that were cut short.

Going quiet has more than one cause in Claude Managed Agents (beta). Each agent in a multiagent session runs in a thread, and the `session.thread_status_idle` event fires either because that thread is awaiting input or because it has paused at the budget the whole session shares. The event's `stop_reason` field tells them apart, and a budget pause appears as `stop_reason: budget_reached`. The field has the same shape as `session.status_idle.stop_reason` on the session-level idle event, so code that already parses that one can be reused. The app should inspect `stop_reason` before choosing an icon, using the event's `session_thread_id` and `agent_name` to find the right helper.